**Q: We moved our MCP server from stdio to Streamable HTTP, and the client no longer picks up our stderr output. What changed?**

The transport did. With stdio, the host application captures whatever a Model Context Protocol server writes to stderr. With Streamable HTTP, the client does not capture stderr, so you have to collect logs another way: use your own server-side log aggregation, or use OpenTelemetry, which works on all MCP transports.

To look at the traffic itself, use standard HTTP tooling. Both curl and the Network panel in browser DevTools let you inspect requests and SSE streams. Avoid replacing stderr with protocol logging through `notifications/message`, which is deprecated as of protocol version `2026-07-28`.